**Member invites** is an option that an Enterprise Admin Console organization for Claude Desktop 3P can turn on when it doesn't use single sign-on. It is found under **Organization settings > Organization and access**. One warning applies if permission policies restrict users: don't set **New member approval** to **Approve automatically**. With that value, a restricted user can leave the Claude organization, join it again in no group, and get the organization-wide settings.